"Stream-first" names a sequencing rule in Claude Managed Agents (beta): the session's SSE (server-sent events) stream is opened before the user message goes out. The reason is that the stream delivers only those events that occur after it opens. In the Go SDK, the rule puts `client.Beta.Sessions.Events.StreamEvents` ahead of `client.Beta.Sessions.Events.Send`. Below, `params` is a `BetaSessionEventSendParams` value holding the message.

```go
stream := client.Beta.Sessions.Events.StreamEvents(ctx, session.ID, anthropic.BetaSessionEventStreamParams{})
defer stream.Close()

if _, err := client.Beta.Sessions.Events.Send(ctx, session.ID, params); err != nil {
    panic(err)
}
```